A law firm alert or aggregator post saying "the FTC issued X" is not something to rely on directly; the step to take is to locate X on ftc.gov first and rely on that. Such reports count as leads and not as authority, and each item drawn from a commentator or aggregator feed is marked `[secondary source]` in the digest. This rule comes from the Regulatory Source Catalog used by reg-feed-watcher, a skill in the regulatory-legal plugin of Anthropic's claude-for-legal GitHub repository.